Some ticket classification responses from the Claude API arrive with no `thinking` block even though the request asked for summarized thinking. This is expected on simple tickets, where Claude can go without thinking. The behavior occurs under adaptive thinking, which is the mode requested with `thinking: {"type": "adaptive", "display": "summarized"}`.